Keeping the SDK secret on the server side is one goal when structuring an Android app for the Zoom Meeting SDK. A second is stopping the UI from owning auth/security logic, and a third is enabling a deterministic retry policy when join or start fails. These are the reasons that the partner-built Zoom plugin for Claude gives, under the heading "Why this split", for its four-layer model of app UI, meeting orchestration, SDK facade and backend signing service.